**Q: Agent gains and loses tools mid-run. Claude Opus 5.6, Messages API. Just edit the `tools` array?**

No. `tools` is part of what Claude Opus 5.6 verifies in its prefix check, which confirms that the `system` prompt, `tools`, and messages ahead of a returned `thinking` block are unchanged. Editing the array mid-conversation can fail that check, and a failure returns a "bound to a different conversation" 400 error by default.

Use the append-only pattern: add or remove tools in a system message appended to the conversation. This capability is in beta, so send the beta header for the platform you use. Because the earlier part of the request stays intact, the pattern keeps your prompt cache hits as well.